**We already have a playbook and an escalation matrix written up. Will legal-builder-hub's setup make me retype them?**

It shouldn't. The cold-start-interview skill of the `legal-builder-hub` plugin tells Claude to assume the answer already exists somewhere and to ask for a link or a paste before asking you to type from memory. That applies to information likely to be written down, such as a company description, playbook, escalation matrix, style guide, handbook, jurisdiction list or matter portfolio. For anything longer than a sentence, the default ask is "Paste a link or a doc, or give me the short version." The skill's view is that an interviewer who makes people re-type what they have already written has failed at the interviewer's first job.